**Decision guide: does Netlify Enterprise match your Claude projects?**

Three questions help compare a team's situation with what the Claude Marketplace listing for Netlify Enterprise describes.

**1. What is the team building, and where will it go?** The listing addresses teams that use Claude to build what they need, whether that is an internal team tool, a customer app or something in between, and that then need somewhere to deploy it. It presents Netlify as one place to take such a project from prototype to production, and as a flexible platform that the organization can oversee.

**2. Should AI-built work be held to the usual standard?** If the organization wants these projects to meet the same bar as the rest of what it ships, the relevant features in the listing are SSO (single sign-on), role-based access, audit logs and enterprise-grade security. The listing groups them under giving every team a secure, governed platform.

**3. Which tools does the team already rely on?** According to the listing, Netlify Enterprise integrates with GitHub and GitLab, and with major CMS (content management system), commerce and data platforms. It also names the Netlify MCP server; MCP stands for Model Context Protocol, a way of connecting a model to outside tools. The listing says that these connections let Claude build, deploy and manage sites inside the workflows a team already has.

A team whose answers line up with all three descriptions is the audience that the listing addresses.